**Introhive MCP Server: how many tools, and what are they called?**

One. The Tools list on Introhive's plugin page in the Claude marketplace has a single entry, `ask_introhive`. The same page describes several tasks that Introhive says Claude can perform with the server, including identifying who knows a key prospect, pinpointing at-risk accounts, surfacing cross-sell signals and generating meeting briefs. None of those tasks is shown with a separately named tool, so a professional services firm reviewing the Introhive listing on claude.com will find `ask_introhive` as the only tool name given.